`wp-woocommerce` provides WooCommerce store management as part of the Wordpress MCP plugin in the Claude marketplace. It works through the WordPress MCP Adapter. The component's listing says to use it when the user asks about topics that include "orders", "products", "customers", "sales", "inventory", "coupons", "WooCommerce", "store" or "ecommerce". It sits in the plugin alongside `wp-admin` and `wp-content`.